**Picking a version for an MCP server behind a versioned API**

A remote endpoint such as `https://api.myservice.com/mcp/v2.1` already has an API version, and the published Model Context Protocol (MCP) server should follow it. The endpoint appears in the `remotes` array of `server.json`:

```json
{
  "type": "streamable-http",
  "url": "https://api.myservice.com/mcp/v2.1"
}
```

For the MCP Registry (preview), the aligned value for this server is `"version": "2.1.0"` at the top level. The guidance covers remote servers that have an API version.